A grant-writing tool has run on Claude Opus 5 through the Claude API, freely editing its system prompt between turns. The team plans a move to Claude Opus 5.6 and wonders which saved conversations the newer model will scrutinize.

The prefix check compares `system`, `tools`, and earlier messages with what preceded a returned thinking block. It applies under two conditions together: a model with preserved thinking produced the block, and the request goes to one of those models. Claude Opus 5.6 is one. On the Claude API, other models such as Claude Opus 5 don't run the check, and the check doesn't cover blocks they produced. The old Claude Opus 5 thinking is therefore outside it. Blocks that Claude Opus 5.6 writes after the move are covered when sent back to it, so the tool should build `system` once per conversation from then on.